**Q: My understanding is that the supplier-quote-request skill in the Claude for Manufacturing plugin won't build an RFQ unless the part has a drawing. Correct?**

No. The hard stop applies to a mismatch: when the drawing revision in the document library differs from the revision in the ERP item master, the skill blocks. It describes that case as "The failure mode this skill exists to prevent." The block is not overridable in conversation and needs its owner at the plant.

Having no drawing at all is handled differently. For a commodity or catalogue item with no drawing, the skill, published in anthropics/claude-plugins-official, instructs Claude to switch to a specification-based request to suppliers and keep going rather than block.